**The plugin marketplace CI actions in anthropics/claude-plugins-community**

The GitHub repository anthropics/claude-plugins-community is a read-only mirror of the community plugin marketplace for Claude Cowork and Claude Code. Its `.github/actions` directory holds three composite actions for continuous integration (CI) on a plugin marketplace: `validate-plugins`, `bump-plugin-shas` and `scan-plugins`. They are designed to work as a system. The repository's README marks the repository as deprecated and says that it will be archived and then deleted.

A common foundation ties the three actions together. Each one is bot-free, and each one reuses the same shell library, `validate-plugins/lib/common.sh`, for its safety predicates. Those predicates cover three things: a host allowlist, a metacharacter blocklist, and discipline around quoting and the `--` marker. The library sits inside the `validate-plugins` directory, yet `bump-plugin-shas` and `scan-plugins` draw on it as well.

The `validate-plugins` action itself plays the role of the gate. It checks a set of invariants numbered I1–I11, and it runs the command `claude plugin validate` on the marketplace and on the plugins that have changed. Its access needs are the smallest of the three: it requires only the `contents: read` permission and uses no secret at all.